At a bicycle repair chain, a developer's Java helper asks Claude one question per run. She has three items on her to-do list: let mechanics ask follow-up questions, give Claude standing instructions about the shop's tone, and find out why a given reply ended.

```java
var params = MessageCreateParams.builder()
    .model(Model.CLAUDE_OPUS_5_6)
    .maxTokens(1000)
    .addUserMessage("Why does a rear derailleur skip gears?")
    .build();

Message message = client.messages().create(params);
```

Each item matches a core pattern of the Claude Messages API, which this Java SDK code already calls. Follow-up questions belong to multi-turn conversations, standing instructions belong to system prompts, and the cause of a reply's ending belongs to stop reasons. Claude Platform teaches all three, along with other core patterns, in "Using the Messages API", the recommended step after a first successful call.